**When I cancel a dream through the Claude API, do I only get an acknowledgment back, or something I can parse?**

You get the dream itself. A successful (200) call to `POST /v1/dreams/{dream_id}/cancel` returns a `BetaDream` object, which describes the asynchronous job that reorganizes a memory store. Its `type` is `"dream"`, and its fields are:

- `id`, `status`, `session_id` and `instructions`
- `created_at`, `ended_at` and `archived_at`
- `error`, with `message` and `type`
- `model`, with `id` and `speed`
- `inputs`, `outputs` and `output_behavior`
- `usage`

Two cautions apply when parsing it. The `usage` values can keep changing after the response, and the Dreams API is in research preview, so this shape may change without the deprecation period that stable endpoints receive.